A reviewing attorney opens a draft plan for a new regulation and wants to know whether its citations came from a legal database or from Claude's memory. She sees no warning across the top and wonders where to look.

The reg-gap-analysis skill in the privacy-legal plugin, from Anthropic's claude-for-legal repository, tells Claude to run a pre-flight check before emitting the remediation plan. Claude checks whether a legal research connector is reachable for the session: Westlaw, an EUR-Lex or regulator-site connector, or any research MCP (a connected research tool) the firm has configured.

If none is configured, or none returns results, Claude records that in the **Sources:** line of the reviewer note and does not put a standalone banner above the output. Individual citations keep their inline `[model knowledge — verify]` tags. The attorney should read the **Sources:** line and then those tags.